**One citation parser for both retrieval designs**

Two teams share a display component. The first lets `claude-opus-5-6` call a knowledge base tool, and the second sends pre-fetched passages in the user message. Both use the Claude Messages API with citations enabled on their `search_result` blocks, so both see the model attribute borrowed information automatically and in the same format. The component therefore needs a single code path, keyed on the citation type `search_result_location`. Attribution can be sparse or absent if either team's prompt demands JSON-only output.